A veterinary-scheduling company is starting a monthly Claude spending report, and the developer's first draft copies an older colleague's script that calls the Usage and Cost API. She wants to know whether that is still the right base for new code.

The Usage and Cost API became a legacy API on October 29, 2026. It remained supported, so the colleague's script was not cut off. That same day Anthropic launched the Usage and Cost Analytics API in beta, which reports token usage and cost for both Claude Console and Claude Enterprise organizations.

A new report can start on the Usage and Cost Analytics API, provided the team accepts a beta. Each call carries the `analytics-usage-cost-2026-08-24` beta header. For the older script, Anthropic published a guide titled "Migrate from the Usage and Cost API".